**Q: It would be easier to use a broad Subject pattern on our Linked billing app so we never have to update it. The identity provider is ours anyway, so what's the harm?**

The harm is that more than your back end could pass as your app. For a Linked billing OAuth app (Claude API beta, customers paying through their own Claude organization), Anthropic's authorization server `auth.claude.com` accepts every token from your identity provider that fits the **Subject pattern**, which applies to the `sub` claim, or your claim conditions.

A loose match therefore admits any other token from that issuer that happens to fit. Tighten the pattern or conditions on the **Client authentication** tab as far as your back end allows.